**What the `actor: null` row holds, and how to get users only**

Usage that is unattributed shows up as a row with `actor: null` when a request to the beta Usage and Cost Analytics API groups by actor, the identity behind each request. Identities that are not users get rows in that result too. A Claude Enterprise team used to the legacy `user_usage_report` and `user_cost_report`, which list one row per user, will want both kinds gone. Adding the actor-type filter does that, and the full equivalent of those reports is `group_by[]=actor&actor_types[]=user_actor`.